"A break that review finds and the tooling never learns is one a user finds next time." This is the reason reviewers of the Anthropic Terraform provider are given for asking that a break missed by CI's `breaking-changes` job be covered afterward, either by a `tools/tfcompat` check or, for breaks that occur while talking to the API, by a provider test. The sentence comes from REVIEW.md in the repository anthropics/terraform-provider-anthropic.